**`claude_proj_doc_` IDs and project documents**

`claude_proj_doc_` is the ID prefix of `project_doc` attachments in the Compliance API for Claude Enterprise. A `project_doc` is a plain-text document, and its MIME type is always `text/plain`. The category includes documents that claude.ai converts to text when they are added to a project, a Word file being one example. Read these attachments with Get project document content. Download file content is meant for the other attachment type, `project_file`.